Claude Fable 5.2, Claude Opus 5.6, Claude Sonnet 5.6, and Claude Haiku 5.5 each offer a 1M-token context window and 128K max output on the synchronous Messages API. What varies is the base price per million tokens, given as input / output. Claude Fable 5.2 is $8 / $40, Claude Opus 5.6 is $4 / $20, and Claude Sonnet 5.6 is $2 / $10. Claude Haiku 5.5 is priced from $0.10 / $0.50.